**Q: My MCP server for Claude has to accept HTTP requests. I was about to add a web framework to the project and wire up body parsing myself. Necessary?**

Not with the MCP TypeScript SDK. The SDK depends on Express and gives you a ready-made app for it, so you don't install a web framework separately. In JavaScript, import `createMcpExpressApp` and call it:

```js
import { createMcpExpressApp } from '@modelcontextprotocol/sdk/server/express.js';

const app = createMcpExpressApp();
```

The returned value is an Express app with JSON parsing and localhost protection built in. You add your route to it, which in Claude's MCP server quickstart is `app.post('/mcp', ...)`, and then start it with `app.listen`. That quickstart installs only two packages, through `npm install @modelcontextprotocol/sdk zod`, and was verified with `@modelcontextprotocol/sdk@1.30.1`.